Six kinds of Etsy competitor research each have a skill of their own in one Claude plugin. Shop comparison belongs to compare-etsy-shops, price checks to compare-prices and missing tags to find-tag-gaps. Watching saved shops is handled by follow-competitor-shops, a close look at a single listing by study-one-listing, and category leaders by top-shops-in-category. All six come in the Claude marketplace plugin called Competitor Shop Tracker for Etsy.